**Rogue free organizations and ghost accounts as leftover login blockers**

Rogue free organizations and ghost accounts are the two things to check when emails have been updated in OneLogin SCIM provisioning but a person still can't log in to Claude. The first come from free personal accounts created by accident during the mismatch. The second are seats originally provisioned with the wrong email. After checking for both, the person clears browser cookies and retries. The advice is for Enterprise plans and Console organizations using SCIM provisioning.